**Q: Why does a Messages API request with Claude's MCP connector mention the same server twice? It looks redundant.**

The two mentions do different jobs. In the MCP connector (beta), which lets Claude call tools on remote Model Context Protocol servers, `mcp_servers` holds connection details such as the URL and token. Which tools are on, and how each is configured, belongs to an MCPToolset: an object with `"type": "mcp_toolset"` in the `tools` array. Its required string `mcp_server_name` links it to the server. In Python:

```python
client = anthropic.Anthropic()

response = client.beta.messages.create(
    model="claude-opus-5-6",
    max_tokens=1000,
    messages=[{"role": "user", "content": "List your tools."}],
    mcp_servers=[{
        "type": "url",
        "url": "https://example-server.modelcontextprotocol.io/sse",
        "name": "example-mcp",
        "authorization_token": "YOUR_TOKEN",
    }],
    tools=[{"type": "mcp_toolset", "mcp_server_name": "example-mcp"}],
    betas=["mcp-client-2025-11-20"],
)
```

Here `example-mcp` appears once to define the connection and once to attach the tool settings.